**I switched Claude Cowork on for our whole Claude Enterprise org. Some people have it and others don't. I assumed "on" meant everybody?**

Switching it on reaches everybody only on the built-in roles. In Claude Enterprise, members on a built-in role get every surface (a place to use Claude, such as Claude chat, Claude Cowork or Claude Code) that is switched on for the organization. Members on a Custom role work differently: they get a surface only when you grant it to their role. Check whether the people who are missing Claude Cowork are on Custom roles. If they are, grant Claude Cowork to those roles.